A wind-farm planning tool lets Claude start airflow simulations through a custom tool, and each run takes minutes. As a stopgap, the developer replies to the call with the word "PENDING" and intends to deliver numbers afterwards.

Wording alone doesn't hold a call open on the Claude Messages API. With async tools, the `status` field of the `tool_result` block does. A block with `status: "running"` is a running result, and the call stays open. Every other `tool_result` block is a final result and ends the call, so the bare "PENDING" reply closes it.

```json
{ "type": "tool_result", "tool_use_id": "toolu_01", "content": "Simulation started.", "status": "running" }
```

The request must also declare the wait tool, `{ "type": "wait_20261101", "name": "wait" }`. Async tools need no beta header of their own and work on Claude Opus 4.8 and newer models. An older model returns a 400 error for a running result.